# Walkthrough: rescuing one session's files on GKE

A session in a self-hosted Claude Managed Agents deployment on Google Kubernetes Engine (GKE) was created after the last backup, and that backup is now being restored. Sessions created since the backup lose their `/workspace` files when the sandboxes start, so the files must go into a `.tar` file first, one per session.

List the sandboxes, with the environment's namespace after `-n`. GKE uses `sandboxes`; other Kubernetes clusters use `sandboxclaims`.

```bash
kubectl -n cma get sandboxes -o 'custom-columns=NAME:.metadata.name,SESSION:.metadata.labels.anthropic\.com/session-id,SANDBOX:.status.sandbox.name,CREATED:.metadata.creationTimestamp'
```

On GKE the sandbox name is in the `NAME` column (elsewhere, `SANDBOX`). Try a direct copy:

```bash
SANDBOX=<sandbox-name>
kubectl -n cma exec "$SANDBOX" -c worker -- tar -C /workspace -cf - . > "$SANDBOX.tar"
```

If `kubectl` finds no pod, install `jq` and build a temporary pod from the sandbox's pod template. It mounts the claim `workspace-$SANDBOX` read-only and is deleted afterward.

```bash
kubectl -n cma get sandbox "$SANDBOX" -o json | jq --arg volume "workspace-$SANDBOX" '{
  apiVersion: "v1", kind: "Pod", metadata: {name: ("copy-" + $volume)},
  spec: (.spec.podTemplate.spec | {
    runtimeClassName, nodeSelector, tolerations, imagePullSecrets, securityContext,
    automountServiceAccountToken: false, restartPolicy: "Never", terminationGracePeriodSeconds: 1,
    containers: [.containers[] | select(.name == "worker") | {
      name: "copy", image, resources, securityContext, command: ["sleep", "3600"],
      volumeMounts: [.volumeMounts[] | select(.mountPath == "/workspace") | .readOnly = true]}],
    volumes: [{name: "workspace", persistentVolumeClaim: {claimName: $volume, readOnly: true}}]})}' \
  | kubectl -n cma create -f - &&
  kubectl -n cma wait "pod/copy-workspace-$SANDBOX" --for=condition=Ready --timeout=5m &&
  kubectl -n cma exec "copy-workspace-$SANDBOX" -- tar -C /workspace -cf - . > "$SANDBOX.tar"
kubectl -n cma delete pod "copy-workspace-$SANDBOX"
```

Confirm with `tar -tf` that the archive lists the expected files. An agent wrote them, so they are untrusted: unpack them into an empty directory, and keep `git` from running there, including through an editor or a shell prompt.